Section 9 of the Acme Insurance policy manual, titled "Desk Settlement Procedure (Live Calls)", belongs to desk_agent, the eval behind the latency cookbook in Anthropic's claude-cookbooks repository. Acme Insurance is a made-up insurer. The procedure applies when an adjuster asks for a settlement figure on a first-party physical damage claim while the customer is on the line. It directs the desk assistant to work its steps in order and to use only facts in the claim file. Sections 1 to 6 of the manual supply tables and definitions, and wherever they leave room for interpretation, Section 9 controls.